"Claude Code for Semiconductor Teams: Live AMA with Anthropic's Applied AI Team" is an Anthropic webinar that is available on demand. It is run as an open AMA, short for ask-me-anything, a format in which attendees bring their own questions. The invitation asks attendees to put questions to three Anthropic speakers: Eric Burns (Applied AI), Mahima Rupakula (Applied AI, Hardware Design) and Jeff Garcia (GTM). Questions can be about what is working, what is not, and where Claude's capabilities are heading.